The Skills API is the upload destination for custom skill bundles used with Claude Managed Agents (beta). A bundle is a directory with a `SKILL.md` file and any supporting files, sent as a zip archive or as individual files. It goes to the Skills API directly and does not pass through the Files API.